**My Managed Agents workflow run ended with `unknown_error`, and I was well under the agent count, lifetime and open-run limits. Are there other caps?**

Yes. Claude Managed Agents (dynamic workflows, beta) enforces further limits on workflows, the multi-agent programs that agents write, beyond the listed ones such as 1,000 agents per run and the 24-hour default lifetime.

The symptom depends on timing. If the workflow already exceeds one of these unlisted limits at the moment the agent starts the run, the server refuses the start: you receive a `workflow_run.error`, and no run exists. If a run crosses such a limit later on, you also receive a `workflow_run.error`, after which the run can end with `unknown_error`. Look for that error event in the session's events.